# Questions about running a security-review subagent in the TypeScript Claude Agent SDK

A subagent is a separate agent instance that the main (parent) agent spawns for a subtask.

**Can strict reviews use a more capable model than routine ones?**
Yes. A factory function can set both the prompt and the model from a condition:

```typescript
import { query, type AgentDefinition } from "@anthropic-ai/claude-agent-sdk";

function createSecurityAgent(securityLevel: "basic" | "strict"): AgentDefinition {
  const isStrict = securityLevel === "strict";
  return {
    description: "Security code reviewer",
    prompt: `You are a ${isStrict ? "strict" : "balanced"} security reviewer...`,
    tools: ["Read", "Grep", "Glob"],
    model: isStrict ? "opus" : "sonnet"
  };
}
```

**Where is the factory called?**
It is called in the `query()` options, which creates the agent at query time:

```typescript
options: {
  allowedTools: ["Read", "Grep", "Glob", "Agent"],
  agents: { "security-reviewer": createSecurityAgent("strict") }
}
```

**How are the reviewer's messages tied to its task events?**
Each assistant and user message from the subagent carries `agent_id`, the same value as the `task_id` of its task events. Resuming the subagent keeps the ID. The field needs TypeScript Agent SDK v0.3.292 or later.

**Does anything check the reviewer's report on its way to the parent?**
Claude Code v2.1.210 and later scans the final report for instruction-shaped patterns, and the parent reads it after that scan.

**Could a rate limit error come back as the review?**
No. If an API error such as a rate limit stops the subagent early, the error is never passed along as the subagent's result.